**Q: My Claude Code `-p` job says "headersHelper not run" for an MCP server. Does that mean the server never connected?**

It did connect, but with its static `headers` alone. Claude Code skipped the server's `headersHelper` because the helper is a shell command and the folder has no saved trust. The line looks like this:

```text
MCP server 'internal-api': headersHelper not run — this workspace has no persisted trust; accept the trust dialog here once interactively, or set projects["/Users/you/project"].hasTrustDialogAccepted in /Users/you/.claude.json.
```

Claude Code writes this line only in non-interactive mode, once per server. An interactive session records the same refusal in the debug log instead.